**Q: I figured the Claude Cookbook content moderation compiler maps one policy clause to one rule. Why do I see ids like `1.1a` and `1.1b`?**

The mapping isn't one to one. In "Content policy enforcement with Claude," the compiler prompt tells Claude that several requirements become several rules, and the sample compile gave them lettered ids under the clause number. The synthetic alcohol clause 1.1 asks for three things: targeting set to 21+, a responsible-drinking message, and nobody depicted who appears under 25. It compiled to:

- `1.1a_alcohol_targeting_21`
- `1.1b_alcohol_responsible_message`
- `1.1c_alcohol_no_under_25`

Gambling clause 1.2 was split similarly, from `1.2a_gambling_targeting_18` through `1.2d_gambling_no_guaranteed_or_risk_free`. Other clauses kept a plain number, such as `3.2_advertiser_identified`. The policy is invented for the guide and isn't compliance guidance.